### Keeping Claude Code usable when a policy service is down

If an executable gets Claude Code's managed settings from a remote service, an outage that makes it fail at launch locks developers out: interactive use, `claude -p`, Agent SDK sessions, background sessions, and most subcommands all decline to start, with the reason printed. Claude Code does this on purpose, so resilience is the executable's job. It should keep a cache of its own, answer from it, and finish with exit code `0`. This applies to the startup run of any `policyHelper`.